A desktop administrator gets a report that a chart Claude drew in a task can't load its code library. The device runs Claude Desktop 20.3155.0 on third-party (3P), and the network team insists that `cdn.jsdelivr.net` is already open on the perimeter firewall.

In Claude Desktop on 3P, allowing hosts on the organization's firewall differs from the agent egress allowlist, so the firewall change covers only one side. In Claude Desktop 20.3155.0 or later, a drawing reaches that site only if an entry of `allowedEgressHosts` that isn't an object allows it, for example `"*"`, and the perimeter firewall allows it too. With no list, drawings in tasks and chats reach no site. The administrator should add an entry that allows the site and confirm that `disableNonessentialServices` isn't `true`, because with that value drawings still work but reach no site.